A wedding photographer's gallery-delivery app has an agent that should announce finished albums in Slack. Looking for somewhere to put the OAuth access token, the developer considers pasting it into the agent's definition beside the server address.

Claude Managed Agents keeps the two apart. The agent declares the MCP server by name and URL with no authentication, and the secret goes in a vault, the store for MCP server credentials. With the Anthropic Java SDK's beta client the order is:

1. Create the vault with `client.beta().vaults().create(...)`.
2. Add a credential for the server's URL, such as `https://mcp.slack.com/mcp`, using `client.beta().vaults().credentials().create(vault.id(), ...)`.
3. Attach the vault when the session starts.

```java
var session = client.beta().sessions().create(SessionCreateParams.builder()
    .agent(agent.id())
    .environmentId(environment.id())
    .asyncTools(BetaManagedAgentsSessionAsyncToolsEnabledParams.builder().build())
    .addVaultId(vault.id())
    .build());
```

The token therefore never becomes part of the agent object; the session reaches it through the attached vault.